A contractor is building a spending chart for a fan-fiction writing platform and asks for his own organization-level credential. The team lead assumes it will expose little beyond cost figures.

The credential in question is a Console Admin API key, and it has no scopes to narrow. One part of its reach depends on timing. If the Safety Cases API is available to the Claude Console organization at the moment the key is created, the key can read that organization's Safety Cases and respond to them as well. The creation steps offer no way to leave this access out.

Since the key itself can't be trimmed, the control lies with people: limit who can create an Admin API key and who can hold one. The lead should weigh that before handing a newly created key to the contractor.